**Three replies to a pause**

A home-server backup assistant answers every pause from Claude with "ok", whether a backup finished, is still copying, or never started. With async tools on the Claude Messages API, a call to the `wait` tool gets its own `tool_result`, and Anthropic's Python sample for `claude-opus-5-6` picks among three texts:

```python
if late_results:
    wait_answer = "A result arrived."
elif running:
    wait_answer = f"No news. The wait ended after {held_seconds} seconds."
else:
    wait_answer = "No call is running."

{"type": "tool_result", "tool_use_id": call.id, "content": wait_answer}
```

`late_results` holds final results of background calls that just finished, `running` holds the calls still in progress, and `held_seconds` is how long the wait call went unanswered. Order matters: wait calls are answered only after every new call in the response has started. A backup launched in the same response therefore already counts as running when the text is chosen.